Which Claude API version does a Java application's request use? With the Anthropic Java SDK, look at the major version number of the dependency. Each request carries the API version that was current at the release of that major version, so a new major version is the path to a newer API version. For the 3.x line, which began with 3.0.0 as the first release to adopt it, the API version is `2026-10-21`.